**Long cached prompt, refused request, second model**

*Cost-conscious founder, chatty:* We've got a big prompt that's nicely cached on our main Claude model. When it refuses and we resend elsewhere, I assumed the other model just reads that same cache. Does it?

*Answer:* It doesn't. Retrying a refused request on a different Claude model starts with a cold cache, which means the prompt is not already cached for that model. The retry writes the prompt to the second model's cache, and that write has a cost. Fallback credit is the way to avoid it, under one condition: it works on models that return a token, which you redeem. Check that condition for the models you use before leaving the cache write out of your estimates.